Twelve pages of test design went unread by the manager of a farm co-op whose crop-report assistant runs on the Claude API. The developer still needs a yes before the measured latency search, a staged comparison of many speed changes on an eval, can start.

The plan should fill about one screen. It states what will run, in what order, how long it takes, the price as a range, and what the co-op will have at the end. It also names the levers (possible speed changes) that are in, those that are out with a reason on each line, the budget for measuring in dollars and time, and the cost limit per task.

One shortcut exists. Had the manager already named a budget and said not to wait, the plan would count as agreed: the developer writes it at the top of the report and starts.